Halfway through porting a shell script to Terraform, a platform engineer at an insurance brokerage gets stuck on one line. The script configured Claude in the company's Slack channels with hand-built HTTP requests, each carrying a beta header, and she can't see where that header belongs now.

She doesn't have to place it anywhere. When Claude Tag is managed with Terraform, the Anthropic provider sends the beta header, `experimental-claude-tag-2026-10-21`, on her behalf.

The rest of the API's rules carry over. The Claude Tag API's setting values, rate limits and error codes apply to Terraform too, so the move is no way around a limit or a rejected value. Eligibility is also unchanged: the Claude Tag API is in beta and is available to Claude Enterprise organizations only, so the brokerage needs such an organization.